**My serializer skips content blocks with empty text. Some `thinking` blocks come back blank from the Claude API, so they get skipped. Harmless, surely?**

No, those blocks aren't empty in the way that matters. On models with preserved thinking, such as Claude Fable 5.2 and Claude Haiku 5.5, the `thinking` text is empty by default and the reasoning is carried by the block's `signature`. A serializer that drops blocks for having blank text is therefore filtering out thinking blocks, and it does so silently.

Exempt `thinking` blocks from that rule and replay them verbatim, signature included. Removal can also trigger failures: kept blocks must form a contiguous window of the original sequence, so losing one from the middle fails the block after the gap.